**If I switch on file creation, do I lose artifacts? I use them for little React prototypes and diagrams.**

You keep them. Artifacts continue to work while Claude's code execution and file creation feature is on, so you can still create HTML or React apps, markdown documents, mermaid diagrams and SVGs. There is no need to turn the feature off before asking for a prototype.

Two things are worth knowing. With file creation on, Claude uses its computing environment to build artifacts, so the experience may look slightly different from what you are used to. Also, after Claude uses your linked accounts in Personal Finance in a chat, it may not be able to publish an artifact in that chat.